**Q: Say my /math-proof:siege run proved its goal, the judge then raised the goal, and the raised one never got proved. I assume the commit step drops the raised goal entirely?**

It doesn't have to. In the math-proof plugin's siege skill, the judge may raise a proved goal to a more significant statement. The SELECT BRIEF, which governs the commit step, handles the case where that raised goal was not reached in two parts. The draft's main claim is the goal that was proved. Concrete routes toward the raised goal, such as a named lemma chain or a specific construction, may still be committed. The judge can therefore write commit queries asking for a full rigorous proof along those routes while the draft in `DIR/proof.md` keeps the proved goal as its main claim.